**When you no longer want Claude watching a pull request**

There are two ways to make Claude Code quit monitoring a pull request for failing CI checks and reviewer comments. The first is a message: ask Claude to stop watching the PR. The second is a setting: in the cloud session, look in the **Changes** card, open the **⋯** menu belonging to that pull request, and turn off the option labeled **Auto-fix**.